**Can you walk me through what happens when a caregiver cancels in the middle of the night and Zingage picks up?**

Anthropic's case study on Zingage, which runs on Claude, gives a real example from a private pay agency. At 1:45 AM a caregiver called to say she couldn't make her morning shift. Zingage's voice agent recognized her, confirmed which shift was affected, and passed the details to the coordination system. Within minutes Zingage had queried the electronic medical record (EMR), identified the patient's care requirements, and begun outreach, texting 23 caregivers and making AI-powered calls to qualified replacements. By 3:36 AM a replacement was confirmed and assigned in the EMR, with shift notes posted.